**Searching Glean's developer documentation from a Claude plugin**

A developer who is building with Glean may need to look something up in an integration guide, check how one of the APIs works, or read about the SDKs (software development kits) or MCP. These topics are covered in Glean's public developer documentation, and a plugin in the Claude marketplace exists to search it. That plugin, marked as verified by Anthropic, is called Glean Dev Docs.